**Q: I can see blocked Claude requests in the Activity Feed, and I have my scanner's own decision records. What should I save so I can match them up later?**

Store each verdict together with the `reference_id` you returned for it. In Inference hooks, a feature limited to Claude Enterprise organizations, your AI security server answers Anthropic's requests with allow or deny verdicts. Each denial appears in the Activity Feed as an `inference_hooks_request_denied` activity, and that activity includes the `reference_id` from your response. With the same value saved on your side, you join the feed's denials to the matching records in your own system. Keep the `webhook-id` header as the key of each stored record, and use `reference_id` for the join.